**Q: I already have a skill, and now I've revised it. Using the Anthropic Python SDK, how do I add a new version to it, and how can I see which versions it has?**

Skill versions have their own sub-resource, `client.skills.versions`. For both tasks, pass the skill's ID as the first argument, followed by any keyword parameters.

```python
version = client.skills.versions.create(skill_id, **params)
# POST /v1/skills/{skill_id}/versions

page = client.skills.versions.list(skill_id, **params)
# GET /v1/skills/{skill_id}/versions
```

The `create` call returns a `SkillVersion`. The `list` call returns `SyncPageCursor[SkillVersion]`, a page of version objects. The two methods share the path `/v1/skills/{skill_id}/versions` and differ in HTTP method: POST adds a version, and GET lists them.